**Reading console logs, errors and warnings from a tab**

An empty console result from the Claude Messages API's browser toolset is not proof of silence if the tab existed before the driver attached to it. The returned output has two starting limits: it includes only what accumulated after the driver attached to the tab, and only what arrived after the previous read. Log entries, errors and warnings within that window come back one per line. The tool that behaves this way takes a `BrowserReadConsoleInput` and is called `read_console`:

```
name: "read_console"
```